A contributor is writing the code that reads an API key from an environment variable for the Anthropic SDK for Rust. She wonders what should happen when the variable holds something unusable, and how the failure should read.

The CLAUDE.md contributor file in anthropics/anthropic-sdk-rust sets three Rust error rules that apply here. First, library code doesn't panic on what the API, the network or the environment gives it, so a bad environment value must not crash the caller's program. Second, an error message says what happened in lower case, without a full stop. Third, `Debug` and `Display`, the Rust traits that format a value as text, never show a credential. She therefore reports the failure as an error with a lower-case message and keeps the key out of both formatted outputs.